A company selling a smart-kiosk assistant to shopping malls is about to sign a service agreement that runs through the end of 2026. The kiosks depend on Claude Sonnet 4.6, and the developer wants to know whether the model could vanish mid-contract.

Each Claude model has a lifecycle status, and Claude Sonnet 4.6 is listed as "Active (legacy)": it still serves requests, though Claude Sonnet 5.6 is the current Sonnet model. Its retirement will come no sooner than February 17, 2027, which falls after this contract ends. That date is the earliest possible retirement, not an announced shutdown day, so the model may stay longer. A renewal reaching past February 17, 2027 would run beyond the stated commitment for `claude-sonnet-4-6`, and that is the point at which migrating to Claude Sonnet 5.6 belongs in the plan.